**I've inherited a self-hosted Claude Managed Agents server from someone who left. Where can I find operating instructions that match the exact version we're running?**

Look in the archive of the release that is installed. Every release's archive of self-hosted Claude Managed Agents includes an operator guide for that version, in a file named `operator-guide.md`. Since you install each release yourself with this option, use the copy from the archive that matches your running server, and take the new copy when you install a later release. You can also have Claude read the file, so that it can help you configure and run the server and write code that connects to it.